**Optional arguments of `anthropic_beta_agent`**

Beyond the required `model` and `name`, the `anthropic_beta_agent` resource of the Anthropic Terraform provider accepts ten optional arguments for a Claude Managed Agents agent:

- `betas`
- `deletion_protection`
- `description`
- `execution_identity`
- `mcp_servers`
- `metadata`
- `multiagent`, the multiagent orchestration configuration
- `skills`
- `system`, the system prompt
- `tools`

Any of them may be omitted from a configuration.